# Design note: an organization-wide mod for Claude Code

**Goal.** Administrators want one policy applied to Claude Code sessions, with a band above the prompt that shows its status. A mod is a plugin whose JavaScript or TypeScript hooks run inside Claude Code.

**Control point.** Administrators decide whether mods run, and which ones, through managed settings. They can also enforce a policy with a mod of their own, which is the approach taken here.

**Protection from user-installed mods.** The built-in mod `cc-plugin-sec-default` guards what the organization manages from the mods a user installs. It does so only in sessions where the guard loads. Users cannot turn it off, and an administrator sets the order in managed settings. On Claude Code v2.1.333 or later, confirm that it loaded by starting a local terminal session and searching the **Built-in** tab in `/plugin`. A check mark on the **Security default** row means the guard is loaded in that session.

**Cloud sessions.** The policy's hooks run in a cloud session only if the plugin reaches that session, so rollout must cover that step. The band is subject to further conditions:

* Drawings show in the Desktop app and at claude.ai/code, for sessions started from either one or with `claude --cloud`.
* `Image`, `Client`, and terminal-only elements don't appear, so the band uses none of them.
* For an organization on the unified HIPAA configuration, cloud sessions don't show what mods draw.

**Self-hosted environments.** A mod's drawings are visible there only when the environment runs Claude Code v2.1.326 or later, so that is the minimum version for those environments.

**Decision.** Enforcement lives in the hooks, and the band is treated as informational, since some sessions run hooks without displaying it.